Consider a Model Context Protocol (MCP) client, on specification version 2026-07-28, that subscribed to `file:///project/config.json` through a `subscriptions/listen` request with ID `1`. An update to that resource reaches the client as a notification on the open stream. Its `params` hold two things: the resource's `uri`, and a `_meta` object with the subscription ID. The method name is `notifications/resources/updated`:

```json
{"jsonrpc": "2.0", "method": "notifications/resources/updated",
 "params": {"_meta": {"io.modelcontextprotocol/subscriptionId": 1},
            "uri": "file:///project/config.json"}}
```